The Ordinal connector for Claude supports team review on Ordinal, which its marketplace listing calls the LinkedIn-first social media platform for B2B teams. With it, Claude can request approvals, track them and leave comments for the user's team. Three of the connector's listed tools carry names from this area: `ordinal_list_approvals`, `ordinal_manage_approvals` and `ordinal_manage_comments`.